**Q: In a design review I argued that stacking rate limits doesn't count as containing a hijacked agent. Would Anthropic's guidance back me up?**

A: It would. Anthropic's "Zero Trust for AI Agents" guide applies an "impossible vs. tedious" test. If a containment plan relies on friction, such as the attacker having to make a lot of requests or bypass several rate limits, assume it will fail.

The test is used when identifying an agent's effective blast radius, meaning what could go wrong if the agent or system were compromised. That step comes once approved actions, prohibited actions, escalation triggers (conditions requiring human review) and scope limits are in place. If the risk is still unacceptable, the guide says to adjust those settings to restrict the agent further.